Besides calling the Claude API, a concert-ticket support bot on Cloud Run proves its identity to an internal seating service with tokens from the same Google service account. The developer does not want a token minted for the seating service to also unlock Claude.

The fix is the `audience` field of the federation rule. In Anthropic's Workload Identity Federation (WIF), that rule governs which Google identity tokens are exchanged for Claude API access tokens. The bot names an audience when it asks the Google metadata server for a token:

```text
GET http://metadata.google.internal/computeMetadata/v1/instance/service-accounts/default/identity?audience=https://api.anthropic.com&format=full
Metadata-Flavor: Google
```

Set the rule's `audience`, inside `match`, to exactly that value:

```json
"audience": "https://api.anthropic.com"
```

With this pin in place, the rule rejects tokens issued for other consumers, including those the bot requested with the seating service as their audience.